The "Fast Decision Tree" in the Video SDK iOS runbook of the partner-built Zoom plugin (Anthropic's knowledge-work-plugins repository) maps three symptoms in a Zoom Video SDK iOS app to causes. A join that fails immediately points to an invalid or expired token or a session field mismatch. Stuck media state points to a listener binding/order issue or a permission/device problem. Inconsistent behavior after an update points to a wrapper/native SDK version mismatch.